`name`, `model` and `tools` are three arguments of `anthropic_beta_agent`, the Managed Agents agent resource in Anthropic's Terraform provider (beta). The model is an object with an `id`, and each `tools` entry uses the tool type as its key:

```hcl
resource "anthropic_beta_agent" "helper" {
  name  = "Build Helper"
  model = { id = "claude-opus-5-6" }
  tools = [{
    agent_toolset_20260401 = {
      default_config = { permission_policy = { auto = {} } }
    }
  }]
}
```

The API's `{"type": "auto"}` is written `{ auto = {} }` here. With the `auto` policy, a tool call can pause until your client approves or denies it.